`sandbox.credentials.awsPairs` is a Claude Code setting that groups masked environment variables forming one AWS credential, so the sandbox proxy can re-sign SigV4 requests. The variables it names are entries in `sandbox.credentials.envVars`. Masking only the secret key is not enough: requests then fail at AWS. The setting is read from user settings (`~/.claude/settings.json`) or managed settings only, not from project or local files.